**Q: I saw something called WeInc in the Claude marketplace. What does it actually do?**

WeInc is a connector, listed in the Claude marketplace, that makes and publishes real websites from a Claude chat. You add it to Claude, and from the conversation you can get a site onto the internet. Its listing says it suits any kind of business or project. A WeInc site can use your own domain name, carry a contact form, and take online bookings, and you make changes to it by chatting with Claude. Your sites appear inside the chat itself, shown as picture cards, so you can see them while you work on them.